# Worked example: preparing one property listing with Just Listed

Suppose a real estate agent has a house to list and holds a set of photos, a few video clips and a short narration script. Just Listed, a plugin offered in the Claude marketplace, covers several of the agent's needs, as its marketplace listing describes them.

**The agent needs a video file.** The plugin includes a skill called `listing-video`, which turns photos and video clips into a real estate listing video in MP4 format. The work happens right in Claude. The skill adds transitions and smooth camera movement, which its description calls Ken Burns camera moves.

**The video needs narration.** Two routes are available. The agent can paste the script, or can instead provide a recording of their own for the voiceover.

**The video needs finishing elements.** Just Listed adds music and a title, along with the agent's card.

**The property also needs written copy.** Beyond the video, the plugin writes the listing description and social posts.

**The agent wants to know what else viewers will see.** Each video made by the plugin carries a small "Made with Just Listed" tag, and this agent's video would carry it too.

| The agent supplies | Just Listed produces |
|---|---|
| Photos and video clips | An MP4 listing video with camera moves and transitions |
| A recording or a pasted script | The voiceover |

The listing description and social posts round out the plugin's output for the property.